Dev owns a two-truck landscaping business. He once received a sales draft with a tidy opening, a clear offer and a neat close, and he never sent it because it did not sound like him. The outreach-composer skill in Anthropic's Small Business plugin is designed around this problem.

According to the skill, the single most repeated condition owners set for outreach copy is some version of "without sounding like a bot." Its reasoning is that owners will not send copy that embarrasses them, so a message that reads as generated is worth nothing, regardless of how well structured it is. The skill therefore treats voice fidelity, meaning how closely the writing matches the owner's own way of writing, as the product itself. In its words, "Voice fidelity is the product here, not a finishing touch."